**Q: For Claude Tag sessions in the Claude Compliance API, I assumed `started_by_user` always tells me who pinged Claude in Slack. Can I make it a required column?**

Keep it nullable. On an agent-owned remote session, for example a Claude Tag session started by a Slack mention, `started_by_user` identifies the human who started the session only when one is recorded, so it can be `null` on a Claude Tag session.

To recognize agent ownership in results from `GET /v1/compliance/apps/sessions/remote` (Claude Enterprise organizations only), check the ownership fields: `user` is `null`, and `agent_id` carries the agent's ID, which begins with the prefix `cagt_`.